**Behavior-based customer personas in the Claude app**

A customer persona is a profile of one type of customer, with that type's goals and pain points. Building personas has usually meant reading interviews, surveys and support tickets by hand in search of patterns. Claude analyzes all of a team's research at the same time, sales call notes included, and spots behavioral trends across hundreds of data points that a reviewer opening files one by one would miss. The personas it produces rest on how customers actually use the product rather than on assumptions about who they are.

Grounding personas in behavior takes data that reflects behavior. Five kinds of material serve this purpose:

- customers' descriptions of their problems
- frequently asked support questions
- the peak times at which customers seek assistance
- the features that customers mention and the ones they leave unmentioned
- the way customers discuss competitor solutions

This material reaches Claude by two routes, and the task requires both. The team uploads its research files, such as interview transcripts and survey responses. It also enables access to its CRM (customer relationship management system), such as HubSpot, and to its customer service data, such as Intercom. Claude can then look for patterns across every source.

From Intercom conversations, HubSpot deal notes, transcripts and survey answers, Claude identifies behavioral segments, which are groups of customers who act alike. It presents them in an interactive artifact, an explorer that the reader clicks through. The reader switches from one persona to another, moves along journey stages that run from first contact to daily use, and sees the pain points at each stage together with actual customer quotes.